# Onboarding memo: how our services pick a prompt cache lifetime

Welcome aboard. Several of our services call the Claude Messages API with prompt caching, and you will have to decide how long each cached prefix should live. There are two options. The default entry lasts 5 minutes. Adding `ttl` buys an hour at extra cost:

```json
"cache_control": {
  "type": "ephemeral",
  "ttl": "1h"
}
```

Begin by measuring the gap between reuses of the prompt. Our ticket classifier sends its system prompt every few seconds. Anything reused more often than every 5 minutes stays on the 5-minute cache, since the entry keeps refreshing at no additional charge. Where the gap is likely above 5 minutes but below an hour, the 1-hour cache is the better fit.

Three situations tend to fall into that band. One is an agentic side-agent that takes more than 5 minutes to finish before the main agent resumes. Another is a long saved chat where you generally expect the user might not answer within 5 minutes. The third is any flow where latency matters and the follow-up prompt could come later than 5 minutes.

Rate limits offer a further reason. Cache hits are not deducted against the rate limit, so the 1-hour cache is a way to improve our rate limit utilization.

One behavior surprises people when they edit a breakpoint on a running service. Suppose an entry was cached with the 5-minute TTL, and your next request reads it while carrying `"ttl": "1h"`. That read restarts the entry's 5-minute lifetime, despite the `"1h"` in the request.